**Offering an MCP server's tools to Claude from Kotlin**

To pass a Model Context Protocol (MCP) server's tools to Claude, the Kotlin chatbot in the "Build an MCP client" tutorial converts them to the Anthropic Java SDK's format once it has connected. The name, description and input schema carry over, and `tool.description ?: ""` substitutes an empty string for a missing description. The tools come from `mcp.listTools()`, and each converted one enters a `List<ToolUnion>` by way of `ToolUnion.ofTool`.

```kotlin
private lateinit var tools: List<ToolUnion>

// after connecting
tools = mcp.listTools().tools.map { tool ->
    ToolUnion.ofTool(
        Tool.builder()
            .name(tool.name)
            .description(tool.description ?: "")
            .inputSchema(
                Tool.InputSchema.builder()
                    .type(JsonValue.from(tool.inputSchema.type))
                    .properties(tool.inputSchema.properties?.toJsonValue() ?: EmptyJsonObject.toJsonValue())
                    .putAdditionalProperty("required", JsonValue.from(tool.inputSchema.required))
                    .build(),
            )
            .build(),
    )
}

// converts a kotlinx.serialization JsonObject to an Anthropic SDK JsonValue using Jackson
private fun JsonObject.toJsonValue(): JsonValue {
    val mapper = ObjectMapper()
    val node = mapper.readTree(this.toString())
    return JsonValue.fromJsonNode(node)
}
```